**Q: I continued a Claude Code cloud session in my terminal and the early part of the conversation is missing. Bug?**

Probably not. When you continue a Claude Code cloud session in the terminal, Claude Code can load it from the session's last compaction. A compaction is a point where earlier messages in the conversation were summarized. In that case the summarized messages are absent from the terminal session, and Claude Code tells you so:

```
Loaded from the session's last compaction, so the messages it summarized aren't here.
```

If you see this line, the gap is explained: the loaded conversation starts from the most recent compaction, and the individual messages which that compaction summarized are not part of what was loaded.